Seven calendar days, counted from arrival, is the time allowed to answer a Safety Case under Enterprise Frontier Safeguards (EFS) on Amazon Bedrock. A Safety Case is raised when automated review flags Claude transcripts as possible misuse. The work falls to the party holding the bucket: read the listed transcripts, investigate, and write a JSON response named after the Case's ID. Incoming Case files are found under `review-cases/`, and the answer goes to `review-responses/CASE_ID.json`.